What a coding task costs depends on two things, the number of tokens consumed and the price of each token, and a model upgrade can push them in opposite directions. In one Claude Platform upgrade that Anthropic measured on its SWE-bench Pro subset (478 problems, shipped defaults), tokens per task went up while the per-token price went down far enough to leave a net saving. That upgrade was the move from Claude Sonnet 4.6 to Claude Sonnet 5.